**Q: I was going to drop our MCP token script into each user's home folder, and use `%ProgramFiles%` in the path on Windows. Any problem with that in Claude Desktop on 3P?**

Both choices need changing. Claude Desktop runs a managed MCP server's headers helper (the executable in `headersHelper` that prints request headers) under each user's operating-system account. For that reason, install it on every device in a folder that only administrators can change. Any script named in `headersHelperArgs`, the helper's argument list, belongs in such a folder too.

On Windows, pick a folder under `C:\Program Files` and spell out the full path, drive letter included. Don't use a variable like `%ProgramFiles%`. A path such as `C:\Program Files\Corp\corp-sso-token.exe` has the right form.